**Worked example: scoping an illustrated landing page with Claude Opus 5.6**

A small team uses Claude Opus 5.6 through the Claude API to plan a product site and draft its first page.

Their opening request asks how long the roadmap will take. Claude Opus 5.6 can give such estimates as is, whether the subject is a single task or the full plan. The team's two designers will build most pages by hand, though, and the model's estimates usually presume that it does the work itself. So the prompt says who will be working:

```text
Estimate how long each item on this roadmap will take. Two designers will do the work by hand.
```

They read the answer as approximate, since these estimates are rough.

Next they ask for the landing page, and the draft comes back plain. That is expected: on visual tasks such as webpages, artifacts and 3D scenes, Claude Opus 5.6 keeps things simple until asked for more. They resend the request with one sentence added to the same `user` message:

```text
Build a landing page with an illustrated header. Make visuals look better.
```

Anthropic found that even a prompt this simple made a large difference, particularly for illustrations and graphics. The team budgets for about 15–40 percent more output tokens and a considerably longer wait.

Finally they ask for a tagline of at most 60 characters for a directory submission form. Claude Opus 5.6 can slightly exceed such a count, and the form's limit is strict, so Anthropic's word-limit text suits their system prompt. It normally has the model aim for about 70% of a maximum, but for pieces written for a form or application it says to stay just under the limit.